A cached prompt prefix can survive a change in an agent's behavior if the change is announced without editing the top-level `system` field. That is how a Claude API agent can start or stop delegating to parallel subagents by default, the switch known as an orchestration mode, in the middle of a session. The announcements arrive later in the conversation, and only some models and platforms accept them. The feature that carries them is the mid-conversation system message.